An identity administrator at an insurance company built a narrow custom role for the marketing department in Claude Enterprise. Now the marketers want Claude to run parallel threads from a single conversation, as their colleagues do, and he needs to know what the role must include.

They are asking for the new version of Claude projects, which is in public beta. On Enterprise plans, users with custom roles need all of these capabilities to use it:

- Projects (beta)
- Chat
- Code execution and file creation
- Chat and Cowork unified
- Claude Code
- Claude Code cloud sessions

Granting Projects (beta) alone isn't enough. He compares the marketing role with the list and adds whichever of the six are missing, including the two Claude Code capabilities, even though the marketers don't write software.